Debugging architecture, auth, event-delivery, and integration mistakes in a Zoom project requires no MCP connector. Neither does weighing Meeting SDK, Video SDK, Zoom Apps, and REST API against each other, picking the Zoom surface for a new integration, or planning SDK, REST API, webhook, OAuth, and MCP implementations. All of these tasks, along with use of the reference library in `skills/`, are available in the Zoom Plugin for Claude while its connectors are unconnected.